Every laptop at Dmitri's agency has Microsoft Edge, and two of the designers prefer Brave and Arc. As the person who sets up their tools, he wonders whether everyone must switch to Google Chrome before Claude Code can click through client sites for them.

Nobody has to switch. Claude Code's Chrome integration works with Google Chrome, Microsoft Edge, or another Chromium-based browser such as Brave, Arc, Vivaldi, or Opera. What each person needs in that browser is the Claude in Chrome extension, version 1.0.36 or later, which is available in the Chrome Web Store. Dmitri should check the version on any machine where the extension was installed earlier. Each user also needs Claude Code, a direct Anthropic plan (Pro, Max, Ultra, Team, or Enterprise), and a `/login` sign-in before running `claude --chrome`.